A "Can't reach" or "Remote Control disconnected" message at claude.ai/code or in the Desktop app has no single fix, because the remedy depends on what Claude Code is doing on your computer. If an interactive session there shows a `Remote Control disconnected` line, follow the reconnect steps for the reason that line gives. If Claude Code isn't running at all, start it again and bring the session back. Remote Control runs as a local process, so the session stays offline while the `claude` process is stopped.